**Preparing a Python client before adding a calculator tool**

Before Claude can be offered a calculator, the Python code needs an installed SDK, a client object and a model name. In the April 3, 2024 Claude Cookbook recipe on calculator tools, `%pip install anthropic` handles installation, `Anthropic()` builds the client for the Claude API, and the chosen model is `claude-opus-4-1`, assigned to `MODEL_NAME`:

```python
%pip install anthropic
```

```python
from anthropic import Anthropic

client = Anthropic()
MODEL_NAME = "claude-opus-4-1"
```